**I figured Claude Tag is deny-by-default for hosts I haven't listed. True?**

Not as a rule. When no domain entry (a Bundle's per-host allow or block rule) and no credential matches a request, Agent Proxy, Claude Tag's network layer, defers to the network access setting of the channel's environment, the sandbox that Claude works in.

There is one exception. If an entry names the host but allows only some methods or paths, Agent Proxy refuses unmatched requests to that host. Allow entries are method-limited by default (`GET`, `HEAD`, `OPTIONS`), so a default allow entry for `status.example.com` gets a `POST` to that host refused, even if the environment would have permitted it. The Claude Tag API for these entries is a beta limited to Claude Enterprise organizations.